**Does an MCP Interest Group have to ship something?**

*I'd like a place to swap notes with people who care about the same corner of MCP, but I don't have a spec change in mind. Is an Interest Group the wrong fit?*

It fits well. As defined in SEP-1302, the Model Context Protocol governance proposal created on 2025-08-05 (Final, kept as a historical record), an Interest Group exists to facilitate discussion and knowledge-sharing among community members who share an interest in some MCP sub-topic or context. Its focus is collecting problems. Those problems may or may not turn out to be worth solving through SEPs (MCP proposals) or other community artifacts. Producing deliverables is the role of Working Groups.